For a year, a custom CLI has run sample requests through a Claude-powered SQL query helper and written results in a format of its own. The team now wants the `report.html` that the `/claude-api build-eval` workflow produces, and fears having to abandon the CLI to get it.

The CLI can stay. In an eval of a Claude app, the harness is whatever runs the app over the test inputs, and it may be a Python script, a CLI or a pytest suite. The report depends on one contract only: output in the defined shape of `results.jsonl` and `traces/`.

The work is therefore a thin adapter that takes what the CLI already produces and emits it in that shape. The harness is not replaced by the workflow's scaffold, and an existing grader is likewise wrapped instead of rewritten.